A sales director proposes letting an AI agent log in as her and work through several systems overnight while she is away. The identity team hesitates but struggles to say why. Jason Clinton, Anthropic's Deputy CISO, explains the problem with what he calls the agentic identity spectrum. Everything Anthropic deploys, he says, sits at one of two ends: the system service account, which has no human identity attached, or the human credential, where the person at the keyboard is accountable. The director's plan falls in the middle, where an agent carries a person's delegated identity into systems that person is not watching. That is where accountability gets ambiguous, and Clinton writes that "ambiguous accountability is how incidents become unexplainable."